The two engineers behind a recipe app use Claude Haiku 5.5 to pull ingredient lists out of user-submitted text. They are drawing up next year's roadmap and want to know how long they can leave that pipeline alone before a forced model swap takes up a sprint.

Anthropic publishes a retirement commitment that answers this. Claude Haiku 5.5 (`claude-haiku-5-5`) will be retired no sooner than October 7, 2027, one year after its release on October 7, 2026. The words "no sooner than" make that date the earliest possible retirement, not a scheduled shutdown day.

The team can therefore plan on the model not being retired before October 7, 2027. As that date approaches, they can consult the Model deprecations page, which tracks lifecycle status and retirement commitments for all Claude models.